**The 120-second limit behind `marketplace_validate_deadline_exceeded`**

`marketplace_validate_deadline_exceeded` is the `manifest_error_code` given when a plugin marketplace validation has not completed within 120 seconds. It can come from `validate_repository` or `validate_archive` in the Claude Enterprise Plugins API. Since either endpoint may use the whole 120 seconds, configure the client with a timeout well over that figure, so that it is still waiting when the report arrives.